Marco supports a call center whose Claude Desktop configuration doesn't use Claude's virtual machine. He worries that each morning, before the app reaches the company's configuration endpoint, it might start downloading the virtual machine anyway.

The call center uses a bootstrap server, a self-hosted HTTPS endpoint that returns each user's settings as JSON, and its response includes:

```json
{ "desktopHome": "off" }
```

Setting `desktopHome` to `off` leaves the virtual machine unused. In Claude Desktop 19.28495.1 or later, the device saves a mark of that in the small record it keeps from the last applied response. At the next launch, the app neither downloads nor starts the virtual machine until it applies a response from the bootstrap server.

The mark goes away if a user signs out, because signing out deletes the record. To cover that case, Marco also sets the key in each device's own configuration.